Mei maintains a weekly chart of Claude API usage for a dental software company. She wrote a helper that invents placeholder rows for quiet weekends and sorts everything by date, and now the script crashes when it reads the first item of an idle day.

The legacy endpoint she calls, `GET /v1/organizations/usage_report/messages`, already covers what the helper does. Its `data` array lists time buckets oldest first, one per `bucket_width` interval, with at most `limit` buckets on a page. Intervals with no usage are included, and their `results` list is empty. Mei should treat an empty list as zero usage.

Each bucket has an inclusive `starting_at` and an exclusive `ending_at` in RFC 3339 format, so a daily bucket from `2025-08-01T00:00:00Z` to `2025-08-02T00:00:00Z` excludes that final instant. New integrations should call `GET /v1/organizations/analytics/usage`.